**I saw `BetaSomeTool` in a Claude C# example. Which namespace is it in, and what type does `Tools` take?**

`BetaSomeTool` is a placeholder: it stands for whichever beta tool class your feature uses, such as `BetaAdvisorTool20260301` for the advisor tool. The `BetaTool*` types belong to `Anthropic.Models.Beta.Messages`.

On the Anthropic C# SDK's beta endpoint, `client.Beta.Messages.Create`, you set `Tools` to an array of `BetaToolUnion` and put the tool objects inside it:

```csharp
var response = await client.Beta.Messages.Create(new MessageCreateParams
{
    Model = "claude-opus-5-6",
    MaxTokens = 4096,
    Betas = ["<beta-flag>"],
    Messages = [ new BetaUserMessageParam { Content = "..." } ],
    Tools = new BetaToolUnion[] { new BetaSomeTool { ... } },
});
```

Before compiling, substitute the real class name, that tool's own properties for `{ ... }`, and your feature's flag for `<beta-flag>`.